**Q: What should I have in place before opening multiple Claude Code sessions on one project?**

The prerequisite is a CLAUDE.md file, because all sessions read it. Each parallel session is a separate Claude Code instance with its own conversation and context window, so something you explained in one chat is not part of another session's history, while the contents of CLAUDE.md reach every session. A feedback loop also helps, meaning a way for a session to verify its own work. A session that can check its own results needs less supervision from you, which matters when your attention is divided among several tasks. Write the CLAUDE.md first, and treat the feedback loop as a helpful addition that reduces the supervision load.